An account coordinator at an events agency opens the Claude app each morning and types the same three paragraphs about which venues her team is booking, who the client is and how her manager likes budgets laid out. She wonders whether there is a way to stop repeating herself.

Anthropic addressed this on September 11, 2025, when it introduced memory in the Claude app. With memory, Claude remembers a user's projects and preferences along with those of their team, which removes the need to re-explain context and keeps complex work moving forward. The rollout began that day for users on Team and Enterprise plans, so an agency on either plan was in the first group. The coordinator turns the feature on in Settings.